`&anthropic.ToolBash20250124Param{}` is a complete declaration of the bash tool in the Anthropic Go SDK, even with nothing between the braces. Its `Name` and `Type` fields have `constant.*` types, whose zero value marshals correctly. Most Anthropic-defined tool structs work this way. The tool-search params don't, because their `Type` is a string enum that the caller must set.

```go
bash := &anthropic.ToolBash20250124Param{} // sufficient
search := &anthropic.ToolSearchToolRegex20251119Param{
    Type: anthropic.ToolSearchToolRegex20251119TypeToolSearchToolRegex20251119, // required
}
```